While tidying an old integration, a contractor named Tomás finds a line that attaches a dated opt-in string to every request his client's invoicing app sends to Claude Opus 5.5. He wonders whether deleting it is safe, and whether leaving it in will start causing errors.

The string is the `fast-mode-2026-02-01` beta header, which requests needed while fast mode was a research preview. Anthropic's changelog says the preview has ended for Claude Opus 5.5, so the header is no longer needed on Opus 5.5 requests. Nothing breaks if code still sends it, either. Tomás can remove the line during his cleanup or leave it for later, and the Opus 5.5 calls work both ways.

He should check which models that line serves before deleting it everywhere. Fast mode is still a research preview on Claude Opus 5 and Claude Opus 4.8, and requests to those two models should keep the header.